Teachers use a school timetabling assistant, built on `claude-opus-5-6`, whose schedule solver needs several minutes. One teacher closes the session mid-solve and reopens the chat the next morning, and the assistant sits waiting for a schedule that nobody is computing.

The solver runs through async tools on the Claude Messages API: the app answers the call at once with a `tool_result` whose `status` is `"running"` and delivers the outcome later. The API never requires such a call to end, so stopping work on the conversation, whether for a user cancel or a process shutdown, was allowed. The trouble comes when the conversation is sent again. The call's latest result still says `running`, and Claude might wait for a result that never arrives.

If the app can still send the solver's real outcome, it sends that. Otherwise it ends the call by adding a `failed` result to `messages`.